On her first day with the email-agent demo (anthropics/claude-agent-sdk-demos), a bootcamp graduate wants a script that reacts to incoming mail. She has an empty file open and no idea what belongs in it.

What she is writing is a listener. The demo's UI State and Components Specification shows one at `agent/custom_scripts/listeners/finance-email-tracker.ts`. The TypeScript file has two exports, a `config` typed as `ListenerConfig` and an async `handler`, and it imports its types from `'../types'`.

```typescript
import { ListenerConfig, ListenerContext, ListenerResult, Email } from '../types';

export const config: ListenerConfig = {
  id: "finance_email_tracker",
  name: "Finance Email Tracker",
  description: "Automatically tracks expenses and income from emails",
  enabled: true,
  event: "email_received"
};

export async function handler(
  email: Email,
  context: ListenerContext
): Promise<ListenerResult> {
  return { executed: false, reason: 'Not implemented yet' };
}
```

The handler receives the email first and the context second. She replaces the placeholder body with her own logic and resolves to a `ListenerResult`.